# The Write-Restricted Token in Anthropic Sandbox Runtime on Windows

Anthropic Sandbox Runtime (`srt`) enforces filesystem and network restrictions on processes at the OS level. In its Windows implementation, which is in alpha, a sandboxed command runs as a separate account named `srt-sandbox`. A separate account does not confine writes by itself. The account belongs to `BUILTIN\Users`, so an ordinary token for it could write anywhere `Users` or `Authenticated Users` hold write access, whatever `filesystem.allowWrite` lists. Directories created under `C:\`, trees on data drives and `PATH` directories outside `Program Files` are examples.

To remove those group-held rights, srt runs the process under a write-restricted token. Its restricting SIDs (security identifiers) are the sandbox account, `Everyone`, `RESTRICTED`, and one identifier for each `allowWrite` root of the session. Three kinds of location stay writable: the session's `allowWrite` roots, the sandbox account's own profile, and places that `Everyone` can write. The token has no effect on reads.

The token cannot be switched off through the library, which always passes `--write-restricted-token` to `srt-win exec`. When the token cannot be created, or a command fails under it, srt reports the failure and does not try again under a different token. The `srt-win` helper still accepts a call without the flag, but it refuses one while a kept write grant (a grant on an `allowWrite` root that lasts between sessions) exists or while its absence cannot be established.

The network check uses the same token. The library's `initialize()` verifies the egress fence, the filters that block the sandbox account's direct connections, under the write-restricted token, and it fails if the probe is not blocked. A pass is remembered for the rest of the process. It stops counting when the sandbox account changes through a re-install, or when a session asks for the other loopback mode (`network.allowLocalBinding`).